**Rescued Versus Built In: Two Cases From the Claude for Legal Contributing Guide**

A Claude for Legal plugin (repository anthropics/claude-for-legal) can reach a correct answer in two ways. The skill's own file, SKILL.md, can state the behavior, or something outside the skill can step in, such as a guardrail from the plugin's shared CLAUDE.md. CONTRIBUTING.md treats dependence on a guardrail to fix an error the skill would have made as a "design smell." Two of its examples show the contrast.

| Case | Right answer by rescue | Right answer by design |
|---|---|---|
| A design patent question reaches an infringement triage | The "Scaffolding, not blinders" guardrail lets the model override the utility-patent workflow | The skill itself branches on the patent's D-prefix and routes to the ordinary-observer test |
| A renewal cancel-by date falls on a Sunday | The date lands correctly on the calendar because the user thought to ask about weekdays | The register schema and the Mode 2 output carry the business-day roll-back themselves |

On a good run both columns can produce a correct result. The guide prefers the right-hand column because a guardrail rescue works only if the guardrail fires consistently. It lists four situations where the rescue does not happen: a bad run, a weaker model, a terser prompt, and a future editor who reads nothing but the skill text.

Testing offers a practical way to tell the columns apart. When a QA test passes only because a guardrail fired, the contributor adds that behavior straight to the SKILL.md. The guardrail is kept too, an arrangement the guide describes as "belt and suspenders," but the skill now carries the needed knowledge by itself.